A single Go call is enough to run `claude-sonnet-5-6` with `claude-opus-5-6` available as its advisor on the Claude API, with output capped at 4096 tokens. Sonnet sits in the outer `Model` as executor (the top-level model), and Opus sits in the inner `Model` on the tool. The API rejects with a 400 any pair whose advisor is not >= its executor. The call uses the beta advisor tool through `client.Beta.Messages.New`:

```go
response, err := client.Beta.Messages.New(ctx, anthropic.BetaMessageNewParams{
    Model:     "claude-sonnet-5-6",
    MaxTokens: 4096,
    Tools: []anthropic.BetaToolUnionParam{
        {OfAdvisorTool20260301: &anthropic.BetaAdvisorTool20260301Param{Model: "claude-opus-5-6"}},
    },
    Messages: []anthropic.BetaMessageParam{ /* ... */ },
    Betas:    []anthropic.AnthropicBeta{anthropic.AnthropicBetaAdvisorTool2026_03_01},
})
```